**Running on AWS does not always mean a prefixed ID**

Being on AWS is not enough to tell which Claude Haiku 5.5 identifier applies. Claude Platform on AWS takes the plain `claude-haiku-5-5`, as do Microsoft Foundry and both the Google managed and Anthropic managed Claude Models on Google Cloud. A prefix appears only with Amazon Bedrock: use `global.anthropic.claude-haiku-5-5` for Amazon Bedrock (bedrock-runtime), and `anthropic.claude-haiku-5-5` for Amazon Bedrock.